If the agent loop, tool execution, and runtime should be provided for you, look at Claude Managed Agents, the Claude Agent SDK, or Claude Code. The opposite preference is to call the Claude API yourself, issuing requests one by one and dealing with each response in your own code or script. That style leads to a client SDK such as Anthropic's Go or Python SDK, to the `ant` command-line tool, or to one of Anthropic's libraries.